**An editing tool with no caching exceptions**

Some Claude API tools come with their own prompt caching caveats. Toggling web search invalidates the system and messages caches, for example, and computer use screenshots affect the messages cache. A developer reviewing a tool list for such caveats will find none attached to the text editor tool. Being a standard client tool, the text editor needs no caching treatment beyond the general prompt caching rules.